**Q: Total beginner here. When Claude Platform OAuth talks about a "Claude organization," is that my company or my customer?**

It can be either one. In Claude Platform OAuth, a beta service, a Claude organization is an organization account with Anthropic. Your company has one, and every customer that links its organization for billing has one as well. A billing link therefore involves two organizations.

Check whose organization is meant each time the term comes up. Your own organization holds your OAuth app registration and the user profile records that represent your customers. The customer's organization is what gets tied to one of those user profiles when the customer links to your app.